At a software consultancy, account managers chat with Claude while developers run Claude Code. The security engineer would rather not watch the two groups with two tools, and he wants to hear about an attack while it is happening.

Straiker fits because its integration with the Claude Compliance API provides real-time security for Claude Enterprise across both Claude chat and Claude Code. It detects prompt injection (planted instructions that try to redirect Claude), data exfiltration (data being moved out improperly), and agentic misuse. Visibility, enforcement, and forensic investigation across all Claude surfaces sit in a single platform.

For Claude Enterprise, the Compliance API exposes chats as well as Claude Code session content from the CLI and Claude Desktop. Only the Primary Owner can enable it, from Organization settings > API. The engineer then needs an access key from "+Create key" to connect the instance to Straiker.